**Q: My manager says that once we accept grants from Claude Managed Agents, Claude Tag comes along for free since both are Anthropic products. True?**

No. The verification rules for workload authorization grants, the short-lived JWTs that identify an agent and its organization to your token endpoint (beta, available by request), apply to Claude Managed Agents only. Claude Tag's tokens use a different format, so they fail the Managed Agents checks, and an authorization server built around those checks will turn them away.

Plan Claude Tag as its own piece of work. Its setup is described in "Connect an authorization server" at https://claude.com/docs/claude-tag/admins/federated-access/authorization-server.